**Why monthly spend ended above the amount a customer set**

A customer who allowed a linked app $200 USD for the month may see a total higher than $200 USD. The Claude API doesn't cut off work in progress when the limit is passed: in-flight requests complete, and the one that pushes spend over the line gets served as well. An app with many simultaneous requests can therefore go over by a larger amount. This is expected behavior for an app's spend cap in Linked billing, which is in beta on Claude Platform.